**Q: Our company has a Demand Partner account with PubMatic, and I heard we can handle getting our DSP set up through Claude. True?**

That is true. DSP onboarding is the capability that the PubMatic MCP connector for Claude lists for Demand Partner accounts. It lets a Demand Partner submit DSP details and go-live configuration. The connector works through conversational prompts, so you connect your PubMatic account and make the request to Claude in natural language. Tool availability in this connector follows the PubMatic account type, and only the tools that your authenticated account is entitled to are shown. DSP onboarding is the one key capability on the Claude marketplace listing that is marked Demand Partner.